**I gave each of my subagents its own IAM role in Claude Managed Agents on Amazon Bedrock. When a coordinator calls them, they each run under their own role, correct?**

That's not how it works. Inside a coordinator's session, subagents run as the session's IAM role. The role named on a subagent's own agent definition isn't the one used there.

On Amazon Bedrock, where Claude Managed Agents is in beta, every agent is created with `execution_identity`, which names the role its sessions run as unless a session names another. Suppose the coordinator's session runs as role A and a subagent's agent was created with role B. In that session the subagent runs as role A, so plan role A's permissions with the subagents' work in mind.